After a week of experiments, a startup founder named Grace lists her sandboxes and finds dozens of idle ones. She asks whether cleanup is broken and how to clear them.

In the `openshell/` demo of anthropics/claude-quickstarts, stopped `shs-*` sandboxes pile up in `openshell sandbox list` by design. Each NVIDIA OpenShell sandbox belongs to one Managed Agents session. Stopping it keeps `/workspace` for the session's next message, and nothing removes the sandbox afterward. One command deletes them all:

```
openshell sandbox delete $(openshell sandbox list --selector app=shs-openshell --names)
```

The command does not spare active work. It deletes running sandboxes as well as stopped ones, and their decision logs go with them. Grace should run it only when no session is live.